**How do I upload our `managed-mcp.json` to the Claude Code admin console so it reaches every developer?**

There's no way to do that. Server-managed settings, which Teams and Enterprise organizations configure on claude.ai, can't distribute a `managed-mcp.json` file. To set MCP (Model Context Protocol) server policy from the console, deliver the `allowedMcpServers` and `deniedMcpServers` keys in your server-managed settings. On Claude Code v2.1.259 or later, `managedMcpServers` can also provide remote `http` and `sse` servers, without the exclusive control that the file takes.

If the file is already deployed at its system path on your machines, it keeps working. Claude Code reads `managed-mcp.json` separately from the managed settings tier, so the file still applies while server-managed settings are in effect.